**Q: What kinds of big-data jobs does Anthropic say its batch API can handle?**

Anthropic names scalability for big data as a benefit of the Message Batches API, which it introduced on October 8, 2024 to process large volumes of queries asynchronously. Its announcement gave three kinds of large-scale task: dataset analysis, classification of large datasets, and extensive model evaluations. Anthropic's claim is that developers can handle these without infrastructure concerns. They submit their queries in batches (up to 10,000 per batch at launch), and Anthropic handles the processing at a 50% discount compared with standard API calls.